**Plugin marketplaces in the Claude Desktop migration to Claude Enterprise**

Plugin marketplaces migrate from Claude Desktop on a cloud provider to Claude Enterprise when three conditions hold. The user added the marketplace over HTTPS from github.com, gitlab.com, bitbucket.org, or a GitHub Enterprise host that the organization connected to Claude. The skills settings are on. Claude can access the repository. Users then install the plugins they want in **Plugins** or **Customize > Plugins**, whichever the sidebar shows. Other marketplaces, remote connectors, and plugins users didn't upload are not migrated and have to be set up again.